**What is No Cows? I saw the name among Claude plugins and can't tell what it does.**

No Cows is a plugin listed in the Claude plugin marketplace on claude.com. Its job is to bring a board called the no-cows board into Claude, so that the board's cards and goals can be reached from there. The link between Claude and the board is the no-cows MCP connector. The listing sums the plugin up as "The no-cows board in Claude" and says that its features, from seeing what is next to managing the board, work through that connector.